**The repository clones fine, but pull requests start nothing**

Arjun, a mobile developer, ran `/web-setup` in the Claude Code CLI, and his cloud runs can clone his repository. He took that to mean GitHub was fully connected, yet he can't get new pull requests to start his automated review.

Cloning access and event delivery are separate. `/web-setup` grants repository access for cloning, but it does not install the Claude GitHub App and does not enable webhook delivery. A GitHub trigger on a Claude Code cloud scheduled task (formerly a routine, in research preview) requires that app on the repository being subscribed to, whether the trigger is configured on the web or from the CLI.

On the web at claude.ai/code/routines, the UI prompts Arjun to install the app when it's missing. From the CLI, he installs it first from https://github.com/apps/claude and then adds the trigger.